**Q: Our Okta admins let any engineering team create API Services apps. Does that matter for the Claude API federation rule I'm about to write?**

It matters a great deal if your rule leaves out `subject_prefix`. In Workload Identity Federation (WIF), a federation rule decides which outside tokens Anthropic will exchange for its own access token. Every service app registered under the same Okta authorization server issues tokens with the same issuer, so a rule without `subject_prefix` matches all of them. Any team that can register a service app on that server could then obtain a federated Anthropic token. Put your app's Client ID, which Okta places in the `sub` claim for `client_credentials` tokens, into `subject_prefix` so the rule selects only your app.